**Q: I have several saved environments in Claude Desktop's Code tab and don't want to paste the same variable into each. Is there one place that covers all local sessions and always wins?**

There's one place that covers them all, but it doesn't always win. Add the variable to the `env` key in `~/.claude/settings.json`:

```json
{
  "env": {
    "KEY": "value"
  }
}
```

That sets it for every local session, whereas a variable in a saved environment reaches only sessions started from that environment. The exception: if the variable is already in the environment that Desktop starts the session with, Claude Code ignores the value in `settings.json`. Also note that dev servers don't get variables from `~/.claude/settings.json`.